**One assistant turn reprocessed after a reminder clears**

Consider a Claude API conversation in this order: a user turn with a cache breakpoint, a one-turn reminder, an assistant turn, then a new user message. Sending that last message stops the reminder from rendering, yet the cache hit on the first user turn survives, and only the single assistant turn in between is processed again. A breakpoint placed further back would keep matching too. This is how prompt caching behaves with turn-scoped system messages, set by `clear_at: "next_user_message"` under the beta header `mid-conversation-system-clear-at-2026-08-21`.